To read a list of RBAC (role-based access control) Groups into a Terraform configuration, use Anthropic's official provider, published as `anthropics/anthropic`. The groups come back in an attribute list named `items`, which is read-only and holds the entries that the lookup returned. The data source that supplies this list is `anthropic_rbac_groups`. Because the Anthropic Terraform provider is beta pre-release software in public beta, later versions may bring breaking changes.